**Q: I updated a Claude API user profile and the response showed `programs.cyber` as null, though it read `active` earlier. Did my update remove the customer from the program?**

That response cannot tell you. The `programs.cyber` field gives a profile's standing in Anthropic's Cyber Verification Program, and `null` ordinarily means that the profile has no status in it. However, only retrieving the profile gives the full answer. A list response or an update response can show `null`, or a status other than `active`, for a profile that reads `active` when retrieved. Retrieve that profile and base your decision on the value you get there. Send no user-profiles beta header when you do, since `programs` is absent under `user-profiles-2026-09-04` and earlier beta headers.